For reviewing an open pull request, with the option of publishing the result on GitHub, the anthropics/claude-cookbooks repository provides a slash command. The user identifies the pull request by giving either its PR number or its URL, and the command refers to that value as `$ARGUMENTS`. The file that defines this command is `.claude/commands/review-pr.md`, and its one-line description reads "Review an open pull request and optionally post the review to GitHub".